`max_tokens=200` is one of three arguments that Anthropic's Python content moderation examples pass to `client.messages.create`. The second, `model="claude-haiku-4-5-20251001"`, selects a Haiku model, chosen for lower costs. The third, `messages`, holds a single `"user"` message whose content is the entire assessment prompt, including the text to moderate and the unsafe categories.

```python
response = client.messages.create(
    model="claude-haiku-4-5-20251001",
    max_tokens=200,
    messages=[{"role": "user", "content": assessment_prompt}],
)
```